**Our AWS config files aren't in the usual place. Can Claude Desktop read them from another folder, and is a symlink OK?**

You can choose the folder, but don't use links. In Claude Desktop on 3P with Amazon Bedrock, `inferenceBedrockAwsDir` (**AWS config directory**, a string available since version 1.2581.0) is the folder that holds the AWS config and credentials files. It defaults to `~/.aws` when no bearer token is set, so with a named profile you fill it in only if your files are somewhere other than `~/.aws`.

Use regular files, not links, and keep them in a folder of their own. If your setup uses a `credential_process` program, keep that program in a location where the user cannot write.